**Could someone paste a complete Python example of a Claude call with a task budget? I keep guessing at the shape.**

Two pieces turn the feature on: a `task_budget` object inside `output_config`, and the beta header `task-budgets-2026-03-13`, which the Python SDK takes through `betas`. A task budget is an advisory token allowance for Claude's whole agentic loop, and the feature is in beta. This call streams from `claude-opus-5-6` with a budget of 64,000 tokens:

```python
client = anthropic.Anthropic()

with client.beta.messages.stream(
    model="claude-opus-5-6",
    max_tokens=128000,
    output_config={
        "effort": "high",
        "task_budget": {"type": "tokens", "total": 64000},
    },
    messages=[
        {"role": "user", "content": "Audit this repo for security issues."}
    ],
    betas=["task-budgets-2026-03-13"],
) as stream:
    response = stream.get_final_message()
```

Note that `max_tokens` is a top-level argument, whereas `task_budget` is nested next to `effort`.